**Q: Is there a dial for how much work Claude puts into each step of my managed agent? And what happens if I leave it alone?**

That dial is `model.effort`. On a Managed Agents agent it controls how hard Claude works on each inference call, and it has five levels: `low`, `medium`, `high`, `xhigh` and `max`. In the agent returned by the Claude API's `POST /v1/agents` endpoint (beta, requiring `anthropic-beta: managed-agents-2026-04-01`), the level appears as an object rather than a bare string:

```json
{"effort": {"type": "xhigh"}}
```

Leaving it out does not leave it empty. When you supply no effort, it is resolved to the default for that model at save time, so the returned agent always includes `model.effort` and shows the level that was chosen.